Henrik maintains a tool that mirrors a team's shared notes onto laptops. Every few minutes it downloads the complete text of each note from the Claude API just to learn whether anything changed, and usually nothing has.

The download is unnecessary. Memories, the text documents held in a Claude API memory store (beta), carry two fields that are always populated: `content_size_bytes`, the size of the content in UTF-8 bytes, and `content_sha256`, a hash of the content. Both appear whichever `view` is used, including `view=basic`, where `content` itself is `null`:

```json
{
  "path": "/team/standup.md",
  "content": null,
  "content_size_bytes": 0,
  "content_sha256": "content_sha256"
}
```

Henrik's sync client can now request the `basic` view, compare those two values with what it recorded last time, and fetch the text only for memories whose values differ.